Cowork appears in both session families of the Compliance API. A Cowork session on a user's machine, captured while the user is signed in with a Claude Enterprise account, is a local session and comes from the local session endpoints. One started on claude.ai web or mobile is a remote session, which runs in the cloud in an Anthropic-managed environment and comes from the remote session endpoints.